**Q: What rounding does Pitch Agent's pitch-deck skill suggest for each kind of number?**

Its calculation reference, `calculation-standards.md` in Anthropic's anthropics/financial-services repository, lists typical conventions, which are to be adjusted to the magnitude of the values and the template style:

- Market sizes of $10bn or more go to the nearest $1bn (18.47 → $18bn).
- Market sizes under $10bn go to the nearest $0.5bn or $0.1bn (2.3 → $2.5bn).
- Size ranges match the precision of their sources (14.9-22.1 → $15-22bn).
- CAGR, the compound annual growth rate, goes to a whole percent or 0.5% (16.4% → 16% or 16.5%).
- Market share goes to the nearest 5% or matches its source (27.7% → 25% or 30%).
- Revenue in $m takes one decimal (18.47 → $18.5m).
- Multiples take one decimal (9.688 → 9.7x).